A new hire, Oyelaran, inherits a Claude API app that turns photos of metal parts into 3D models. The code describes an image, models it, renders it, compares, and sometimes goes around again. He wants a name for the design so that he can explain it to his team.

The image-to-CAD workflow is an example of the evaluator-optimizer pattern, in which a producer creates output from input and a grader evaluates it against some criteria. Here the producer is Claude using the CadQuery library to model the part and create a rendering. The grading step is Claude comparing that rendering against the original image. The repeated passes that Oyelaran noticed are the feedback loop: when the grader finds issues, feedback returns to the producer at the modeling step, and the cycle continues until the output is accepted.